Claude in Amazon Bedrock runs entirely on AWS-controlled infrastructure, with AWS as the operating party. For that reason it is the offering to choose, over Claude Platform on AWS, when an organization requires FedRAMP High or needs AWS to be the sole data processor. On Claude Platform on AWS, Anthropic operates the stack and is the data processor for inference.